A university media technician is pulling up recorded lectures for a professor. Listing them works, but asking for one lecture's transcript timeline fails with a message about a missing permission. She wonders why access to the list was not enough.

On the Zoom MCP server, the two recording tools need different scopes, which are named permissions. The Zoom plugin's zoom-mcp skill fixes each missing-scope failure by adding the matching one. For `recordings_list`, add `cloud_recording:read:list_user_recordings`. For `get_recording_resource`, add `cloud_recording:read:content`.

Her listing succeeded, so the first scope is in place. The failing call is `get_recording_resource`, the tool used for transcript timelines, and she needs to add `cloud_recording:read:content`. Had the listing failed instead, the other scope would have been the one to add. The skill names both as prerequisites of its recording-oriented retrieval path.